`/video_management/playlists` is the Zoom Video Management API path for playlists as a collection, where GET lists them and POST creates one. Adding `{playlistId}`, the identifier of one playlist, gives the path on which PATCH updates that playlist and DELETE deletes it. The Video Management reference in the Zoom plugin for Claude places these four operations under the Playlists tag.

```
GET    /video_management/playlists                ListPlaylists
POST   /video_management/playlists                createPlaylist
PATCH  /video_management/playlists/{playlistId}   UpdatePlaylist
DELETE /video_management/playlists/{playlistId}   DeletePlaylist
```